The finance head of an advisory firm is drafting a budget note about adopting an AI tool. A colleague mentioned some kind of introductory offer, and she wants the terms right before she writes anything down.

The page for Anthropic's webinar "Inside Claude for Financial Advisors" announced a one-time usage credit. It came with conditions: it was for advisory firms, the firm had to set up a new Claude Enterprise plan, and the deadline was September 30. A one-time credit is not a recurring discount, and the wording ties it to a new plan, so her note should state both points along with the date. The page presented the credit as part of the webinar's walkthrough of how a firm gets started with Claude for Financial Advisors, the offering that connects Claude to the tools a firm already runs on.